# Code Review: Archiving Claude Code `/insights` Reports

The `/insights` command in Claude Code analyzes recent sessions on the local machine and writes an HTML report on how you work. A developer proposed this script:

```bash
# Save the report before the next /insights run destroys it
cp ~/.claude/usage-data/report.html ~/archive/insights-latest.html
```

**The comment is wrong about the risk.** `~/.claude/usage-data/report.html` holds the latest report, but each run also saves a timestamped copy in the same directory, so earlier reports survive a new run. Age is what removes them. At startup, Claude Code deletes files older than `cleanupPeriodDays`, 30 days by default, the same schedule as other session data. Copying the whole directory keeps the history:

```bash
mkdir -p ~/archive/insights
cp -R ~/.claude/usage-data/. ~/archive/insights/
```

**Archived reports may cover only part of the history.** A run analyzes at most 200 sessions it hasn't seen before and skips very short ones. A header such as `200 sessions (412 total)` means that 200 sessions were analyzed out of 412, so check the header before comparing two reports.

**Sections can differ between reports.** An estimate of how many permission prompts auto mode could have handled can appear when auto mode is available to the session and recent sessions mostly ran without it. Other reports lack that estimate.

**Frequent runs have a cost.** `/insights` works on any plan and with any provider, but it uses the same provider and account as regular sessions. Its tokens count against the plan or API usage, so running it more often to build the archive adds to that usage.